`created_at` and `updated_at` are two date-time fields on a Claude Managed Agents list item on Amazon Bedrock, returned by the beta List Agents endpoint. The first records when version 1 of the agent was created and stays identical on every version. The second records when the version that the item shows was written. In this sample agent at version 1, the two values match:

```json
"created_at": "2026-03-15T10:00:00Z",
"updated_at": "2026-03-15T10:00:00Z"
```